A furniture maker's assembly-manual generator has two complaints filed in the same week: the step layout changed without a release, and prompt cache hits fell on the day a writer uploaded revised instructions. Both can trace to one setting.

The uploaded instructions are a custom Agent Skill on the Claude API, referenced with `"version": "latest"`. Pinning it to a `skver_...` version ID addresses both problems. Updates to the Skill no longer alter deployed behavior, and the cache is protected, because under `"latest"` a newly published version can invalidate the cached prefix when it changes the Skill's description. The pinned `container` value in Python:

```python
container = {
    "skills": [
        {
            "type": "custom",
            "skill_id": "skill_01AbCdEfGhIjKlMnOpQrStUv",
            "version": "skver_01AbCdEfGhIjKlMnOpQrStUv",
        }
    ]
}
```

Keeping the Skills list and its order consistent across requests is also needed for the best caching.